**Routing across Claude models on Bedrock with attribution turned on**

An application that attaches an end customer's user profile ID to every Amazon Bedrock request, whichever Claude model it selects, needs one special case. All models on Bedrock take the ID except one, and for that model a request carrying the ID risks a `400` error. Have the code drop the ID whenever the chosen model is Claude Opus 4.1.